**Q: Our downloader rejects any Compliance API Artifact response that lacks `Content-MD5`. It's failing on lots of downloads. Isn't that header always sent?**

It isn't, so make the check conditional. On the Download Code Artifact Content endpoint (`GET /v1/compliance/apps/code/artifacts/{artifact_id}/content`), `Content-MD5` is a base64 value, and its presence depends on what is being returned:

- The ZIP of a Claude Doc or a Claude Sheet always has it.
- A single file has it only when that file is stored uncompressed.
- A ZIP archive of a version's files, returned for other Artifacts with `multi_file_format=zip`, never has it.

Check the body against the header whenever it is present. Its absence is normal for a single file stored compressed and for a ZIP archive of a version's files.